**I assumed `secret_store` needs its own cloud login method. The AWS block has no field for one. What am I missing?**

Nothing is missing from the block. When a self-hosted Claude Managed Agents server stores vault credential secrets in AWS Secrets Manager or Google Cloud Secret Manager, it authenticates to that cloud just as it does for inference. For Azure Key Vault it uses Microsoft Entra ID, the same way it authenticates for Microsoft Foundry.

You still have to grant the server's identity access to the secret manager, using the matching file in the release archive's `iam/` directory. HashiCorp Vault is the store whose block names a login method: exactly one of `approle`, `kubernetes` or `token_file`.